**Q: I assumed Norway's wealth fund manager adopted AI as part of a big hiring push, bringing in new teams along with new tools. Is that what happened at NBIM?**

No, the motive was the opposite. Norwegian Bank Investment Management (NBIM) turned to AI because it had to scale its operations without expanding its 700-person workforce. Anthropic's financial services guide to building autonomous AI agents describes the challenge in two parts: NBIM needed to increase efficiency dramatically, and it needed to do so while keeping its high standards for investment analysis and decision-making. Its answer was to deploy Claude across the whole organization, in partnership with Anthropic and AWS.